One sentence added to the architect subagent's prompt supplied the scope gating that chaos validation needed. A different prompt stopped headless (no human in the loop) sessions from wasting money on infrastructure validation. Twilio's Michael Carpenter reported both fixes from the Feature Factory, his Claude Code development system, as cases of a pattern that he said held everywhere: if the AI is not behaving as intended, the remedy is almost always "communicate better," not "build more."